**Who can decline an RFQ in claude-for-manufacturing**

Declining a customer inquiry is an estimator's act in Anthropic's claude-for-manufacturing plugin, and elapsed time cannot stand in for it. The skill that fills in the intake form, `customer-inquiry-intake`, is barred from ever setting `bid_decision_state: declined`. The lifecycle field `inquiry_state` offers no way around this, because neither `closed` nor `declined` exists among its values. Both restrictions come from the plugin's intake form contract, under which a timeout never turns into a decline.